Archive-on-ingest, copying content to your own storage at the moment you read it from the Compliance API, is how chat content and remote session transcripts (sessions in the cloud) outlive their deletion. A legal hold is one situation that calls for it. The copy should cover four kinds of content: chat, file, artifact and remote session. Waiting does not work, because content that has already been deleted is unavailable through the Compliance API.